Numbers Game – Square, a Claude marketplace plugin that books clients' Square activity into QuickBooks Online or Xero, has a group of tools for period summaries, payouts and tie-out. The period summary tools are `square_propose_period_summary`, `square_book_period_summary` and `square_reverse_period_summary`. For payouts, the plugin offers `square_list_payouts`, `square_get_payout_breakdown` and `square_book_payout`. Tie-out, which means comparing Square's totals with what was booked, has `square_tie_out`.